**Connected workspaces** is the area of the **Slack** page in the Claude Tag admin settings where another Slack workspace is paired or an existing one is disconnected. Claude Tag is Claude working in a team's Slack channels, on Team and Enterprise plans, and the **Slack** page is opened from the **Channels** tab at `claude.ai/admin-settings/claude-tag`. Disconnecting a workspace permanently deletes that workspace's Claude data.